Writing a script and then running it is one way for an agent to produce a Word document. A Claude Agent SDK demo takes this route for resumes: the `.docx` file comes from executing a JavaScript file that the demo itself generated, and that script uses the `docx` library. This is how Resume Generator, in the anthropics/claude-agent-sdk-demos repository, turns its web research into a finished resume.